Doppel, which detects phishing and other social engineering, processes real cases before they enter an eval (a set of examples used to test its models) or a training set. A redaction step strips out the recipient and other personal details. Emails that touch sensitive categories, such as health information or anything about children, are dropped altogether. Anthropic's case study of Doppel lists these steps among the ways customer data stays protected.